**Is anyone watching the response begin?**

A person reading a reply as it arrives cares about when it starts, while a pipeline that needs the finished text cares about when the task ends. On the Claude API, cutting the prompt mostly lowers the pipeline's bill, because generating output usually takes up most of its time. The reader gains speed, since each uncached input token lengthens the delay before the reply starts on each call carrying it. That delay is time to first token, or TTFT.